**Q: I'm writing a helper in Go that turns our config file into the list of MCP servers for a Claude Managed Agent. What type should the helper return, and what do I need from the config?**

Return `[]anthropic.BetaManagedAgentsURLMCPServerParams`, which is the type of the `MCPServers` field on `anthropic.BetaAgentNewParams`. Every element identifies one MCP server with two strings, a `Name` and a `URL`:

```go
func mcpServers() []anthropic.BetaManagedAgentsURLMCPServerParams {
    return []anthropic.BetaManagedAgentsURLMCPServerParams{{
        Name: "github",
        URL:  "https://api.githubcopilot.com/mcp/",
    }}
}
```

Tokens and other authentication stay out of these entries. They belong in a vault, the Managed Agents credential store, which a session attaches through `VaultIDs` when it is created. Pass the helper's result to `client.Beta.Agents.New`, which sits in the Go SDK's beta namespace.